**Q: I searched my Claude OpenTelemetry message attributes for `tool_use` and found nothing, although the model definitely called tools. How do tool calls and results show up, and can I tell MCP calls apart?**

On Claude API and Anthropic SDK spans, content blocks are renamed to the part types of the OpenTelemetry GenAI conventions:

| Content block | Message part |
| --- | --- |
| `tool_use`, `server_tool_use` | `tool_call` |
| `mcp_tool_use` | `tool_call` with `anthropic_mcp_server_name` |
| `tool_result`, `mcp_tool_result`, server tool results such as `web_search_tool_result` | `tool_call_response` |

Search for `tool_call` instead. An MCP call is the one carrying `anthropic_mcp_server_name`. A `tool_use` block that has a `toolset_name`, such as `computer`, produces a `tool_call` part with `anthropic_toolset_name`.